Setting `enable_analysis` is what gives the merchant agent in anthropics/commerce-agents its `run_analysis` tool, which is then added to a list of tool contracts kept in a fixed order. The agent also has three built-in presentation tools with their own payload schemas; chips are separate and are in `commerce_common`. Within the `merchant_agent` package, the presentation schemas are in `tools/presentation.py`, and the ordered tool contracts are in `tools/registry.py`.